**Questions and answers on the trivago MCP server**

*Which tools does the trivago MCP server provide?*
It provides three. The Trivago listing in the Claude marketplace names them as `trivago-accommodation-radius-search`, `trivago-accommodation-search` and `trivago-destination-price-trends`. Each name begins with the prefix `trivago-`.

*What does a user get back from a search?*
The response is a set of hotel options shaped by the details the user supplied. Prices come from more than one booking site. Alongside them the server returns photos, the key details of the accommodation and links where the user can learn more.

*Is a search limited to cities?*
No. Cities and whole countries are accepted as locations, but a user can also search by a particular venue, a landmark or some other point of interest. Travel dates are the other input, and the search covers other accommodations as well as hotels.

*What does the listing claim the server is for?*
According to the Trivago listing, the server offers AI assistants an efficient means of helping users find "the right stay at the right price." This is the listing's own plain-terms summary of the product.

*Where is it found?*
Trivago appears in the Claude marketplace on claude.com, where it can be added to Claude. The listing presents it as trivago's metasearch for finding hotels and comparing prices from multiple providers.